# Questions about essential telemetry with the Enterprise Admin Console

These answers concern Claude Desktop on third-party (3P) when the app gets its configuration from the Enterprise Admin Console.

**What counts as essential telemetry?**
Crash reports, error stack traces, and performance timings. They include the app version, OS, error type, and redacted stack frames, and never the content of prompts or responses.

**Are reports sent as soon as they are created?**
In Claude Desktop 20.3155.0 or later, they wait on the device at first. The app holds them until a user has signed in and Anthropic has told the app which data terms the organization has.

**Which terms make the app discard them?**
Any one of four. The organization is HIPAA-ready; it has zero data retention or a retention period other than Anthropic's default for the data Anthropic stores for it; it manages its own encryption keys or has approval to add them; or its data storage is outside the US. The app then deletes the reports and sends none.

**We shortened how long chats stay on devices. Does that trigger deletion?**
No. The console's retention periods for on-device chats, tasks, and Code sessions aren't counted.

**Can a report escape before the terms are known?**
One can. If the app fails to start before it has ever read the organization's terms, it reports that failed start.

**Does Keep only your organization ID and restrictions on disk turn the category off?**
Only part of it. On Claude Desktop 2.7032.0 and later, that console switch stops the app's crash reports even while `disableEssentialTelemetry` is `false`. Stack traces for errors and performance timings continue to leave the device as long as the key stays `false`.